**Q: Just checking: the report from the Receipts plugin stays on my computer and doesn't get posted anywhere, right?**

Right, going by its listing in the Claude plugin marketplace. Receipts, the Claude Code plugin that produces a personal impact report for a manager conversation or a self-review, saves the finished report to your home directory. The listing says the report "stays on your machine" and is "published nowhere." Look in your home directory to find it after the plugin runs. The claim concerns the finished report specifically. The same listing says that a small aggregate summary of counts and project names is sent in order to write the report, while the mining of your transcripts and git history is done locally.